A fund accountant has written instructions so that Claude drafts her month-end variance notes, but every run comes back in a slightly different shape and tone. She wants to know what techniques exist for making the results steady. The skill-creator skill in the financial-analysis vertical plugin of Anthropic's GitHub repository anthropics/financial-services covers this in its reference file output-patterns.md. That file describes two patterns for skills that need to produce consistent, high-quality output. One is the Template Pattern, in which the skill supplies a template for the output format, as strict or as loose as the need requires. The other is the Examples Pattern, in which the skill supplies input/output pairs when quality depends on seeing examples. For her notes, she could fix the layout with a template, add sample pairs to show the style, or both.